**Q: How do I correctly change my toolset's `permission_policy` in an agent file synced by `ant apply`?**

Write out the full value you want. In Claude Managed Agents files for Anthropic's `ant apply`, this holds for any key inside a field, including a toolset's `default_config` and the `permission_policy` within it:

```yaml
tools:
  - type: agent_toolset_20260401
    default_config: {permission_policy: {type: auto}}
```

The rule applies even when the value you want is the default. Deleting the key or writing `{}` is not the way to reset it; after a deletion, `ant apply` can report no change and keep the old value. The exception is `metadata`, where deleting a key from the file does remove it.